Tomasz writes backend code in a JetBrains IDE and relies on Claude Code's connection to his editor. When his company announced a strict approved list of MCP servers that mentioned nothing about editors, he drafted a ticket asking for his integration to be added before it broke.

He can skip the ticket. Some built-in MCP servers are exempt from Claude Code's `allowedMcpServers` check, the step where a server normally has to match an approved URL, command or name. One of them is the `ide` server that Claude Code connects to in a running VS Code or JetBrains IDE. Another is Claude in Chrome in terminal sessions. Both load without an allowlist entry. For administrators, this means that leaving these built-in servers off the allowlist does not keep them from loading.